A quantitative analyst built a skill, a reusable add-on for Claude, that ships with a compiled Python library, and she wants to know whether she can save it. Meanwhile, her administrator wonders whether the plugins that colleagues upload get checked at all.

Both questions concern security scans, controlled by `skillScanningEnabled`. Claude Desktop v20.10192.0 (2026-12-29) changed these scans in third-party (3P) deployments in three ways. They covered plugins that people upload. Skills with compiled Python or Node libraries could be saved, with a caution. Most Office files and databases no longer brought a caution. On that version, the analyst can save her skill and should expect a caution because of the compiled library, while an included spreadsheet will usually not raise one.